**Creating and managing a shared drive in Google Drive**

Creating a shared drive takes more than a name: the client must generate a `requestId` and pass it as a query param for idempotency, alongside the body `{"name": "..."}`, on `POST /drives`. Taking a drive out of the user's default view, or bringing it back, uses `POST /drives/{driveId}/hide` or `/unhide`. Renaming or restricting is a `PATCH` on `/drives/{driveId}`, which also answers `GET` and `DELETE`. The drives a user belongs to are listed, with `pageSize`, `pageToken`, `q` and `useDomainAdminAccess`, by `GET /drives`. The google-drive-api skill in Anthropic's claude-tag-plugins documents these Drive API v3 calls.